A wrong domain or certificate can go unnoticed after `docker compose up -d`, because only a tool call proves that both are correct for a Claude Enterprise MCP tunnel. That proof comes in two parts. In claude.ai, an organization member has Claude call one of the connector's tools. On the Docker Compose host, the engineer then looks up the MCP server's answer in the log of the stack's proxy, the service named `mcp-proxy`. Together these two parts make up the verification step of the setup.